**Getting `parse ok` from `clear-addin-cache.ps1`**

Seeing `parse ok` on Windows PowerShell 5.1 tells a tester that `clear-addin-cache.ps1` was tokenized with no errors, and a list of messages tells them it was not. The check reads the file with `Get-Content -Raw`, passes `[ref]$e` to collect errors, and branches on `$e.Count`:

```powershell
$e = $null
[System.Management.Automation.PSParser]::Tokenize(
  (Get-Content -Raw .\clear-addin-cache.ps1), [ref]$e) | Out-Null
if ($e.Count) { $e | ForEach-Object { $_.Message } } else { 'parse ok' }
```

This snippet is the parse check that the `verify` skill in Anthropic's claude-for-msft-365-install plugin places ahead of behavioural testing.